**Switching claude.ai accounts during a Remote Control session**

Suppose a Claude Code session has Remote Control on, and you run `/login` in a different terminal to sign in to another claude.ai account or organization. That switch, made on the same machine but outside the session, ends Remote Control, although the local Claude Code session itself continues. Claude Code reports it with a line that starts `Remote Control disconnected — signed-in claude.ai account or organization changed on this machine`.